The `component-patterns.md` reference, found in the plugin-structure skill of the plugin-dev plugin in anthropics/claude-plugins-official, treats scalability as one of its five best-practice areas for Claude Code plugins. It makes three recommendations. "Plan for growth" means choosing a structure that scales. "Refactor early" means reorganizing the plugin before doing so becomes painful. "Document structure" means explaining how the plugin is organized in its README.